**`current_round`, `reps`, `best`, `train_ids` and `test_ids`**

`current_round`, `reps`, `best`, `train_ids` and `test_ids` track progress in `_state.json`, the state file of a `/claude-api hillclimb` loop that reruns an eval on a Claude-powered app after every change.

```json
{"current_round": 2, "reps": 2,
 "approve_each_round": false,
 "best": {"round": 1, "test_score": 0.70},
 "train_ids": ["case_01", ...], "test_ids": [...]}
```

`current_round` is the round in progress, and `reps` is the number of repetitions per case. `best` names the leading round with its test score, where round 0 is the baseline. The two id lists assign cases to the train and test splits, and they are the only required keys.